**Q: Once we've updated the crypto in the code we write ourselves, we're done with post-quantum, aren't we?**

No, because your own code holds only part of it. Anthropic's Michael Moore points out that much of an organization's cryptography lives in the products it buys. For that reason he advises security teams to ask their vendors for post-quantum migration timelines as well. The advice appears in "Seven security projects for defenders to start now," dated December 18, 2026. It fits with how Moore scopes the cryptographic inventory that begins a post-quantum cryptography migration: the inventory should cover suppliers in addition to the organization's applications and infrastructure.